The Console session viewer lets you inspect a Claude Managed Agents (beta) session with no code. It displays the session's transcript, per-tool stats, cost and threads. The viewer also accepts deep links to a single event through a query parameter:

```
?event={event_id}
```

Replace `{event_id}` with the ID of the event that you want the link to open.